Alejandro is a solutions architect whose clients reach Claude through different clouds. One builds on AWS, another on Google Cloud and a third on Microsoft's platform. All three run long conversations, and he wants to know which of them can try sending only the new part of a conversation each turn.

The feature is message threads. As of Anthropic's announcement on November 2, 2026, it is in public beta in four places: the Claude API, Claude Platform on AWS, Claude Models on Google Cloud (Anthropic managed), and Claude in Microsoft Foundry.

Alejandro should match each client's product against those exact names, noting that the Google Cloud entry is the Anthropic managed one. A client on a listed product adds the `thread` parameter and the `message-threads-2026-08-12` beta header. The first request then starts a thread with the full conversation, and later ones send the new messages and the previous response's ID.